**No eval on our project, but my change to the Claude API calls timed faster. Surely something as harmless as caching can be called a win?**

Not yet. A win needs two things on your workload: a measurement showing that the wait fell, and an eval showing that quality held. That applies to caching, streaming and limits too, since no change is safe unchecked. Without an eval, your timing is a direction, and it carries the label "quality not checked". Keep that label on the diff, the report and any commit message. Also quote seconds as a gain only when they were measured. Shipping an unchecked change remains your decision, and `/claude-api latency-optimize` will make the diff if you ask, with the label attached.